The Agent Library is a component of Triple Whale's Claude-powered agent system. It holds pre-built, customizable agents for acquisition, retention, website conversion and business operations, and brands can schedule them to run at different cadences. According to Anthropic's case study, scheduling means brands receive proactive morning briefings with fresh insights across their business instead of reactively investigating issues.